A recipe-planning app has a research assistant that looks up seasonal produce online. It keeps citing low-quality content farms, returns results for the wrong country, and sometimes pulls in enormous pages. The developer has been pleading with it in the system prompt.

In Claude Managed Agents (beta), these behaviors have settings. The `web_search` and `web_fetch` tools are configured on the agent toolset's `configs` entry, which offers these fields:

- `enabled` turns the tool on or off.
- `allowed_domains` and `blocked_domains` restrict which sites the tools can reach.
- `user_location` localizes search.
- `max_content_tokens` caps fetched content.

For the recipe app, `blocked_domains` shuts out the content farms, `user_location` points search at the right region, and `max_content_tokens` limits the oversized pages. One further restriction can come from the environment: if it uses `limited` networking, its `allowed_hosts` list applies to both tools as well.